**Just installed the FiftyOne plugin for Claude. Do I need anything else running before it can touch my datasets?**

Yes. For dataset operations, the FiftyOne plugin requires the FiftyOne MCP Server, named `fiftyone-mcp`, to be running. The plugin's 13 skills connect to that server, so installing the plugin from the Claude plugin marketplace is not enough for dataset work in FiftyOne, the open-source platform by Voxel51. Have `fiftyone-mcp` running first, and then ask for what you need in natural language, for example "Import my dataset from /path/to/data into FiftyOne".